A wedding planner, Amara, has forty messages of venue notes in one thread with Claude. Its recent replies are drifting, and she wants a reset, but she worries about having to retype everything.

She doesn't have to. In Claude Tag, each thread Claude takes part in has its own session, which holds that one conversation. Sending this command inside the thread replaces that thread's session:

```text
@Claude !restart
```

The fresh session rereads the thread. It keeps what's in the messages, including Amara's venue notes, and drops everything else the old session was carrying. Anything that matters but never appeared in a message won't carry over.

She sends the command alone and from within the thread, because at the channel's top level `!restart` targets the channel's session instead. Claude confirms once the replacement session is ready.